**Q: My AWS credentials already imply an account. Isn't `aws_account_id` redundant when I configure the Anthropic Terraform provider for Claude Platform on AWS?**

It's still required. For Claude Platform on AWS, the provider block must contain four arguments: `platform`, `aws_region`, `aws_account_id` and `workspace_id`. None of them is optional.

```hcl
provider "anthropic" {
  platform       = "aws"
  aws_region     = "us-west-2"
  aws_account_id = "123456789012"
  workspace_id   = "wrkspc_01AbCdEf23GhIj"
}
```

The account ID acts as a check: the provider stops unless the AWS credentials that it finds belong to that account. Replace the sample values with your own, using the ID of your workspace for `workspace_id` and that workspace's AWS region for `aws_region`.